**A mod that passes validation but doesn't load**

A Claude Code mod (v2.1.287 or later) can get through validation and still fail to load when an event name passed to `on` is misspelled. The name `tol.call` does exactly this, whereas `tool.calls` is rejected with `"tool.calls" is not an event`. The reliable check is the set of TypeScript declarations generated for the Claude Code build you run: search `claude-code/index.d.ts` under `.claude-plugin/types/` for each name. A pass from `claude plugin validate` alone doesn't prove the event names are right.